**scan-plugins (GitHub Action)**

scan-plugins is a composite GitHub Action kept at `.github/actions/scan-plugins` in the anthropics/claude-plugins-community repository. It runs a Claude-based policy and safety scan over the external entries of a plugin marketplace that have changed. The action is a companion to two others in the same repository: validate-plugins, which acts as the gate on the marketplace and changed plugins, and bump-plugin-shas, which finds stale external SHAs and opens a pull request. A workflow references it by commit SHA:

```yaml
- uses: anthropics/claude-plugins-community/.github/actions/scan-plugins@<PINNED-SHA>
```